# Questions and Answers on Files, Memory Stores and Cron Limits in `anthropic_beta_deployment`

The `anthropic_beta_deployment` data source belongs to the Anthropic Terraform provider, a public beta that manages Claude Managed Agents resources as code. It describes a deployment, an agent bound to an environment, credentials, initial events and an optional schedule.

**Where does an attached file appear in the container?**
At the location given by `mount_path` in the `resources.file` entry. The default for that path is `/mnt/session/uploads/<file_id>`.

**What does `file_id` refer to?**
It is the ID of a file that was previously uploaded. `file_id` and `mount_path` are the two attributes of a file entry, and both are read-only.

**How is a memory store identified?**
Through `resources.memory_store.memory_store_id`, whose value has the form `memstore_...`.

**Can the store come from a different workspace?**
No. The memory store must belong to both the organization and the workspace of the caller.

**Can `schedule.cron.expression` be @daily?**
It cannot, because predefined shortcuts of that kind are unsupported.

**What about schedules down to the second, or limited to a year?**
Seconds fields and year fields are part of extended cron syntax, which the expression does not support.

**Are L, W, # and ? allowed in the expression?**
None of these four special characters is supported, as they also fall under extended cron syntax.

**How do file and memory store references differ in their stated conditions?**
For a file, the condition is that the upload has already happened. For a memory store, the condition is ownership by the caller's organization and workspace.